**Questions and answers on the attributes of `anthropic_service_account`**

These answers concern the `anthropic_service_account` data source in the Anthropic Terraform provider, which is in public beta.

**Which attributes tell one service account from another?**
`id` is the ID of the service account. `name` is a slug identifier chosen by an admin. `description` is optional free text. All three are read-only in the data source.

**Does a service account hold its own authorization?**
The provider's documentation describes a service account as a pure identity made of a name plus an organization. It places authorization on whatever references the account, and names federation rules as those references.

**What does `organization_role` report?**
It reports the org-level role of the service account. The available values are "admin" and "developer".

**Can the data source show who changed an account?**
Yes, for three events. `created_by_actor_id` identifies the actor that created the service account, `updated_by_actor_id` the actor that last updated it, and `archived_by_actor_id` the actor that archived it.

**What form do those actor values take?**
Each is a string holding a tagged ID, and the documentation lists two tags, `user_` and `svac_`.

**Is `id` the same kind of information as the actor IDs?**
They point at different things. `id` identifies the service account being read. The three attributes ending in `_by_actor_id` identify the actors that acted on that account. The update attribute covers only the most recent update.